To make cell A1 bold, colored, filled and centered, and to set column A to a width of 20, a script needs four assignments on an openpyxl worksheet:

```python
sheet['A1'].font = Font(bold=True, color='FF0000')
sheet['A1'].fill = PatternFill('solid', start_color='FFFF00')
sheet['A1'].alignment = Alignment(horizontal='center')
sheet.column_dimensions['A'].width = 20
```

The text style, the solid background and the horizontal centering come from `Font`, `PatternFill` and `Alignment`, all imported from `openpyxl.styles`. These lines are the formatting example in the xlsx skill, found in the excel-demo of the anthropics/claude-agent-sdk-demos repository.